**Design note: what a Claude Code session does for you and where you step in**

*The division of work.* Claude Code's main workflow splits a task in two. You supply the symptom, for example by pasting the error from a failing test and asking for the cause and a fix. Claude does the investigation and proposes the fix.

*The default level of checking.* A new session in the terminal or VS Code starts in auto mode, where Claude works without routine permission prompts. Actions are still reviewed: the classifier, a separate model, checks things like shell commands and network requests.

*Changing the mode mid-task.* The starting mode is not fixed for the session. Pressing Shift+Tab at any moment cycles through Auto → Manual → Accept edits → Plan. Manual is the mode to select when you want to be asked before file changes and most commands.

*The commit as a boundary.* A change to your files does not alter git history until you commit. If the fix produces an unexpected result before that point, `git checkout` undoes it. That makes the time before committing a good moment to rerun the test and look over the change.

*Delegating git.* Once you are satisfied, Claude Code can run `git` on your behalf, with your approval. A prompt such as the following covers staging and the message:

```
Stage my changes and write a commit message that follows our existing style.
```

The message it writes follows the commit conventions that your repository already uses.